After finding a sweater she likes on a clothing site, a teacher spends another twenty minutes searching separately for trousers and then for shoes, unsure whether any of them match. This pattern is the one J.Crew set out to change. Online shopping usually happens one product at a time, so a customer who finds a sweater has to search again for the pants and shoes that go with it. J.Crew's answer, launched on November 12, 2026, is Style Advisor, an AI stylist on JCrew.com that uses Claude. It helps customers shop by complete outfit, so the pieces that belong together appear as one look and the teacher does not have to run a fresh search for each item.